**Measured limits and time zones in grant-rfp-writer**

The pre-submission check of the grant-rfp-writer skill, in Anthropic's Small Business plugin, attaches a condition to two of its seven items. Page and format limits must be respected "measured not estimated," so a guess that a draft fits does not pass. The deadline must be confirmed in the time zone of the solicitation, which is the document that sets out the requirements and the due date. Both checks run before anything is sent.